**Q: I figured "Anthropic managed" versus "Google managed" made no difference for user profiles, since both are Claude Models on Google Cloud. Am I wrong?**

The setup differs quite a bit. With Claude Models on Google Cloud (Anthropic managed), your user profiles live in your own organization on that platform, and nothing needs linking when that organization created them.

Claude Models on Google Cloud (Google managed) keeps them elsewhere. You create them in an organization on the Claude API, or alternatively in one on Claude Platform on AWS, where profiles don't always report restrictions or bans. Every Google Cloud project that sends user profile IDs then has to be linked to that organization.

What the two share is the delivery: the ID travels in the `anthropic-user-profile-id` header.